Planning a maintenance window, a Kubernetes operator at a ski resort wants the shortest possible risky period while fixing a wrong address on the link between Claude Enterprise and the lift-status tools.

On a Helm install of a Claude Enterprise MCP tunnel with a server certificate that setup issues, the risky period is well defined: once the stored domain is removed, new pods can't start until setup passes. The steps run in this order:

1. Prepare the `helm upgrade` command, with `--set setup.force=true` after `-f values.yaml`, without running it. Argo CD users skip this step.
2. Remove the stored domain from the `mcp-tunnel` Secret.
3. Run setup immediately, using the prepared command or, with Argo CD, a full sync with no `setup.force`.
4. After setup passes, wait for any rollout to end and for `Terminating` pods to disappear.
5. Restart the pods.

The same order applies when only the ID is wrong.